A developer upgrades a compiler-optimization agent from Haiku to an Opus model and carries over the old loop, including a line injected before the second turn that says, in effect, "you haven't asked for a second opinion yet."

That line should go. The agent uses the advisor tool, a beta Messages API feature (type `advisor_20260301`, header `advisor-tool-2026-03-01`) that lets the working model, the executor, consult an advisor model. The injected reminder is the mid-conversation nudge, and it targets Haiku executors. In Anthropic's testing, pass rates for Opus executors, reported for the family as a whole, fell slightly with it, so Opus executors should not be nudged.

When one request must include a consult, `tool_choice` can be set to `{"type": "tool", "name": "advisor"}`. That returns `400 invalid_request_error` if the executor rejects forced tool use or the request uses manual extended thinking (`thinking: {type: "enabled"}`).